**Claude Platform on AWS: SigV4 authentication in curl**

Claude Platform on AWS is called, in the example for the beta Create a Message endpoint (Messages API), with AWS SigV4, which is AWS request signing. Three curl arguments carry it:

```bash
--aws-sigv4 "aws:amz:$AWS_REGION:aws-external-anthropic" \
--user "$AWS_ACCESS_KEY_ID:$AWS_SECRET_ACCESS_KEY" \
-H "x-amz-security-token: $AWS_SESSION_TOKEN" \
```

The first names the region and the service `aws-external-anthropic`, the second supplies the access key ID and the secret access key joined by a colon, and the third sends the session token as a header.